**Q: If a Claude Code plugin comes from one of Anthropic's own marketplaces, I can skip checking it, can't I?**

No, review it anyway. In Claude Code, a marketplace is the catalog that Claude Code fetches a plugin from when you install it. Some marketplace names are reserved for Anthropic's own marketplaces, and all the others are third-party. The name of a marketplace, however, doesn't tell you what any individual plugin inside it does. Since an installed plugin can run arbitrary code with your user privileges, the advice is the same whichever marketplace the plugin comes from, Anthropic's included: look at what the plugin contains before you install it.